A cloud engineering manager wants to call an AI model from internal automation, but onboarding a new supplier takes her months of paperwork. She asks how another company avoided that step.

Jamf chose Claude on Amazon Bedrock as the API layer for its embedded automation. Amazon Bedrock is a platform for building generative AI applications and agents at production scale. In Anthropic's case study, Melissa Dunham, Senior Director of Information Technology at Jamf, explained the fit: "Bedrock fits naturally into our infrastructure and procurement frameworks: No new vendor relationships, no new procurement overhead, and it maps cleanly to our existing cloud security and compliance controls like SOC 2 and ISO-27001." Her statement describes Jamf's own setup, where the frameworks and controls were already in place before the company added Claude on Bedrock.